Before saving Claude's summaries to a database, Tomasz deletes introductory sentences and closing remarks by hand. He wants only the summary text.

The Claude Cookbook guide "Summarization with Claude" handles this with tags and a stop sequence, a string at which generation ends. The prompt tells Claude, "Wrap your entire summary in <summary></summary> tags." The Python call then stops at the closing tag:

```python
response = client.messages.create(
    model="claude-sonnet-5-5",
    max_tokens=8192,
    messages=[{"role": "user", "content": prompt}],
    stop_sequences=["</summary>"],
)
summary = get_text(response).split("<summary>", 1)[-1].strip()
```

Here `get_text` is the guide's helper for reading the reply's text. The stop sequence trims the closing `</summary>` tag, so nothing after the summary comes back. The `split` call removes everything up to and including the opening `<summary>` tag, and `strip()` clears the surrounding whitespace.